**`frameDomains` in a custom connector is all or none**

`frameDomains` lists the origins of the websites that an MCP App view loads in an `<iframe>`. For a custom connector, which a user adds to Claude by URL, the list is granted as a whole: the view receives every origin declared in an accepted form, or it receives none. An accepted form here is an `https` origin such as `https://editor.example.com`, optionally with a port, with no wildcard, path or trailing slash. Embedded sites for custom connectors are available to a limited set of organizations, and not in every conversation.